An engineering manager at a mid-sized software company has been asked whether her developers should adopt an AI coding tool. She would rather hear from a company that already works this way than read a feature list, and her calendar leaves no room for a live event.

"Building with Claude Code: Inside Notion's AI development workflow" suits that constraint. It is a webinar on claude.com, offered on demand, so she can watch it between meetings. The webinar showcases Notion's partnership with Anthropic on AI-assisted development. Its featured speakers are Wyatt Horan from Applied AI at Anthropic and three people from Notion: Ben Kraft, Software Engineer, AI Dev Experience; MJ Felix, Product Manager; and Sharabesh Ramesh, Software Engineer. The page is at https://claude.com/resources/webinars/building-with-claude-code-inside-notions-ai-development-workflow.